**Go service, store nearing 10,000 entries. Options for getting the count down?**

There are two, and both are best used before the store is full. A Claude Managed Agents memory store (beta) stops accepting new memories at 10,000.

The first is pruning: remove stale or redundant memories one by one with `DELETE /v1/memory_stores/{memory_store_id}/memories/{memory_id}`. The Go SDK method is `client.Beta.MemoryStores.Memories.Delete()`, which is spelled the same way in C#. TypeScript uses `client.beta.memoryStores.memories.delete()`.

The second is condensing: run a dreaming session, which consolidates fragmented content. It writes the result to a separate new output store and doesn't change the original, so you then move your sessions to the output store and archive or delete the old one.